`storage_profile_still_required` is an HTTP 400 error in the Claude API's beta External Storage feature, which covers buckets registered from an organization's own cloud account. It means the storage is bound to a different user profile from storage the Workspace has attached, or from active or draining storage it once had for safeguards data. Detaching storage that the Workspace uses only for transcripts clears the error. Detaching safeguards storage doesn't, so a new Workspace must be used instead.

```json
{"error_code": "storage_profile_still_required"}
```